An amateur observatory tags telescope images through an unattended pipeline on Claude Fable 5. One long run closed with a thoughtful analysis of why some files were mislabeled and a promise to correct them, but the labels were unchanged. The developer needs a clear rule for when the turn may end.

The suggested system reminder for autonomous pipelines supplies one:

```text
Before ending your turn, check your last paragraph. If it is a plan, an analysis, a question, a list of next steps, or a promise about work you have not done ("I'll…", "let me know when…"), do that work now with tool calls. End your turn only when the task is complete or you are blocked on input only the user can provide.
```

Under this rule the analysis becomes a cue to relabel the files immediately. Only two endings remain: finished work, or a block that the user alone can clear. Offering follow-ups after the task is done, such as a second pass on older images, is still fine.